A travel-booking startup opened its Google Cloud organization in 2025. Its platform engineer runs the Terraform file that the Claude Console supplied for a storage bucket, and the apply halts: "One or more users named in the policy do not belong to a permitted customer."

The file belongs to customer-owned storage in Enterprise Frontier Safeguards (EFS, in beta), which keeps a workspace's Sealed Safety Data in a bucket in the customer's cloud account. An error like this comes from domain-restricted sharing, which permits IAM grants only to members of the organization. It is the default in Google Cloud organizations created on or after May 3, 2024, which covers this startup.

The fix is to allow the required accounts in the organization policy: Anthropic's seven `anthropic-efs-` service accounts at `anthropic-storage-us.iam.gserviceaccount.com`, plus the project's own Cloud Storage service agent. The change can take up to 15 minutes to take effect.